**Do Claude async tools need the beta endpoint?**

A program that only defers slow tool results with async tools works through the ordinary `client.messages.create` call, with no beta header. The requirement changes once a separate beta feature is added. To use server-side `fallbacks` in the same loop, for instance, the request has to include that feature's beta header and be made through `client.beta.messages.create`. Both changes come from the added feature.